# Code review: a telemetry mod for Claude Code

This pull request adds a Claude Code mod, a plugin whose JavaScript hooks module reacts to events. It hooks `telemetry.log`, which fires when a telemetry record is about to be logged. In both versions below, `hook` is the author's handler function.

Submitted `hooks/hooks.json`:

```json
{ "modules": ["./hooks/register.js"] }
```

Submitted `hooks/register.js`:

```js
export function register(on, options) {
  on('telemetry.log', hook);
}
```

**Comment 1: wrong module path.** The one path in `modules` is relative to `hooks.json`, which already sits inside `hooks/`. Drop the extra directory. If you add settings hooks later, they can go in this same file under `hooks`.

```json
{ "modules": ["./register.js"] }
```

**Comment 2: missing filter.** A telemetry hook registered without `{ to: 'collector' }` makes the mod fail `claude plugin validate`. Pass the filter between the event name and the hook.

```js
export function register(on, options) {
  on('telemetry.log', { to: 'collector' }, hook);
}
```

**Comment 3: the module's shape is fine.** The entry point has to be an ES module exporting `register(on, options)`, and this one is. The `.js` extension is accepted, as are `.mjs`, `.cjs`, `.jsx`, `.ts`, `.mts`, `.cts`, and `.tsx`. Should the mod become configurable, declare `userConfig` fields in the plugin manifest and read their values from `options`, where defaults arrive filled in.

**Comment 4: the install instructions need a warning.** The description tells each developer to install the mod personally. Some sessions load Claude Code's built-in guard, for example on a Team or Enterprise login. On v2.1.328 or later, a telemetry hook from a user-installed mod doesn't run in those sessions. The organization's administrator has to install the mod as the organization's own.